A lecturer wants a sandboxed script on Windows to process course materials stored in her Documents folder. The script cannot open them, and she assumes the folder is permanently blocked.

It is not. In Anthropic Sandbox Runtime (Windows alpha), the profile read grant opens only a fixed list of tool and configuration directories. Unlisted ones, such as documents, projects, `%APPDATA%\Code` and `%APPDATA%\Anthropic`, are not readable through the grant, but they are not denied either; most simply get no entry.

A session that needs such a directory treats it the way it would treat a directory outside the profile. She has two choices: name the course folder in `filesystem.allowRead`, or start the session with that folder as its working directory.